**Which terminals give me Shift+Enter newlines in Claude Code out of the box?**

Shift+Enter inserts a newline in Claude Code with no setup in Ghostty, Kitty, iTerm2, WezTerm, Warp, and Windows Terminal 1.25 or later. The version matters for Windows Terminal: in releases before 1.25, Shift+Enter for a newline is not available.

Running Claude Code inside tmux adds a requirement, because Shift+Enter then also needs tmux configuration. So if it works in plain WezTerm but submits your prompt inside a tmux session, look at the tmux setup. Until that is done, Ctrl+J or `\` followed by Enter will add the line break, since both work in every terminal.